**Q: I exported a `.reg` file from Claude Desktop's Setup window and now importing it wants admin rights. It didn't before. Can I still deploy it per user?**

You can, after an edit. For third-party (3P) deployments, Claude Desktop v2.37337.1 (2026-10-13) changed the Setup window's `.reg` export to write machine policy under `HKEY_LOCAL_MACHINE` instead of user policy under `HKEY_CURRENT_USER`. Importing the exported file has needed administrator rights since then. To deploy it as user policy, open the file first and replace `HKEY_LOCAL_MACHINE` with `HKEY_CURRENT_USER`. If machine policy is what you want, import it unchanged as an administrator.